Lena is a developer who has taken on her first Wix project. She expects to spend hours looking through reference pages and asks whether she could look things up from her Claude chat instead.

Seven of the 12 tools in the Wix connector for Claude concern documentation. Five are search tools, each named for a different body of docs: `SearchWixWDSDocumentation`, `SearchWixRESTDocumentation`, `SearchWixSDKDocumentation`, `SearchBuildAppsDocumentation` and `SearchWixHeadlessDocumentation`. Two more are for reading full docs: `ReadFullDocsArticle` and `ReadFullDocsMethodSchema`.

The names show which tool matches which question. A REST question points to `SearchWixRESTDocumentation`, and an SDK question to `SearchWixSDKDocumentation`. Of the two reading tools, one is named for an article and the other for a method schema. Lena gets all seven by choosing "Add to Claude" on the Wix listing in the Claude marketplace.